A solar installer's IT team is building a catalog page so that managers can browse the tool sets available to Claude in Slack. The frontend developer wants the exact fields before drawing the table.

The catalog's rows are Claude Tag Bundles, named sets of access such as repositories and plugins. Listing them through the Claude Tag API (beta, Claude Enterprise organizations only) returns a paginated list, newest first. Items arrive in `data`, alongside `next_page`:

```json
{
  "data": [
    {
      "type": "bundle",
      "id": "capp_011CZkZjLP1cWxj5EtMmdgbq",
      "display_name": "Support tools",
      "description": "Issue tracker and the support runbooks repository.",
      "instructions": "Check the support runbooks before you answer a customer question.",
      "created_at": "2026-09-12T08:15:30Z",
      "updated_at": "2026-09-30T13:02:47Z"
    }
  ],
  "next_page": null
}
```

The table can show `display_name` and `description` as its main columns, `instructions` in a detail view, and `created_at` and `updated_at` as dates. The page keeps `id` for later requests about a Bundle.